Moving an agent from the Claude API to another platform can change whether Claude may continue while a slow tool call stays open. Claude Mythos 5.2, for example, accepts `tool_result` blocks with `status: "running"` on the Claude API, yet it is missing from the supported lists for Amazon Bedrock, Claude Platform on AWS, and Microsoft Foundry (hosted on Azure). The feature concerned is async tools on the Messages API, and its availability depends on the combination of model and platform, so both need checking.